A computer science instructor is preparing a lesson on how a real plugin touches files. She picks the Claude Code pane that lists uncommitted changes and asks which disk operations it uses, and how it reaches settings and stored values.

Her subject is the `diff` mod, the plugin behind `/diff`, whose source is published in the anthropics/claude-code repository. Its hooks are functions of the form `($, e, next)`, and the calls it makes on `$` can be grouped for the class.

The file-system calls number three: `fs.list`, `fs.read` and `fs.stat`. For settings, the `diff` mod calls `settings.read`. For the store, it calls both `store.get` and `store.set`. Students can trace each call from `hooks/register.ts`, the mod's module, into its parts under `hooks/`.